A support team lead has written lengthy instructions for several Claude skills and wonders how Claude can pick the right one without reading everything first. Anthropic's skills guide points to the metadata in each skill's YAML frontmatter, the block holding the name and description, and quotes Anthropic's engineering blog: "This metadata...provides just enough information for Claude to know when each skill should be used without loading all of it into context."

The guide calls this the first level of progressive disclosure. For the team lead, the practical step is to write each description so it can do that job alone, stating what the skill does and when to use it. The guide's recommended structure is [What it does] + [When to use it] + [Key capabilities].